**Getting text out of a scanned document**

To pull text from a scanned PDF, the file is first converted to images and each image is then passed through OCR, meaning optical character recognition. The conversion step is `images = convert_from_path('scanned.pdf')`, a function imported from `pdf2image`. The recognition step calls `pytesseract.image_to_string(image)` once for every page image. Setup requires `pip install pytesseract pdf2image`. This two-step method is the one given in the `pdf` skill that ships with the research-agent demo in Anthropic's claude-agent-sdk-demos repository.

```python
import pytesseract
from pdf2image import convert_from_path

images = convert_from_path('scanned.pdf')
for image in images:
    print(pytesseract.image_to_string(image))
```